**Tool Reference: The Onfire Connector for Claude**

Onfire, an AI revenue-intelligence platform for technical-buyer go-to-market (GTM) work, offers a connector on the Claude marketplace for GTM intelligence, prospecting, and buying signals. The connector includes 24 tools. The groups below are arranged by theme for easier study, and the tool names are exact.

**Prospecting, research and enrichment (eight tools)**

- `ai_prospecting`
- `ai_prospecting_field_glossary`
- `account_research`
- `contact_data_enrichment`
- `deanonymize_emails`
- `match_person`
- `match_company`
- `detect_warm_intros`

**Company, intent and community (six tools)**

- `query_intent_signals`
- `get_company_headcount`
- `search_offices`
- `query_company_filings`
- `community_messages_sentiment`
- `search_community_messages`

**Datasets (four tools)**

- `list_datasets`
- `describe_dataset`
- `query_datasets`
- `download_dataset`

**Remaining tools (six tools)**

- `describe_onfire_schema`
- `get_tenant_settings`
- `get_current_tenant`
- `ask_onfire`
- `load_onfire_guide`
- `resolve_insights`

Several names come in pairs, which makes them easier to remember. The two matching tools are `match_person` and `match_company`. The two tools with community messages in their names are `community_messages_sentiment` and `search_community_messages`. The tenant pair is `get_tenant_settings` and `get_current_tenant`, and `ai_prospecting` has a companion in `ai_prospecting_field_glossary`.

The dataset tools alternate between plural and singular: `list_datasets` and `query_datasets` use the plural, while `describe_dataset` and `download_dataset` use the singular. Three tools carry the Onfire name itself, and they are `describe_onfire_schema`, `ask_onfire` and `load_onfire_guide`.